An integration that works today may need revisiting later if it relies on Claude accounts for sign-in, because the endpoints it calls, the parameters it sends and the behavior it expects are open to change. Production suitability isn't assured either. These cautions apply because signing in with Claude is prerelease software, offered by Anthropic as a Beta Service. The governing terms are the Service Specific Terms together with your agreement with Anthropic, of which the Commercial Terms of Service are one example.